**Once someone switches to Chat and Cowork unified, does their history get relabeled? And will our total spend line jump?**

Neither happens. Chat and Cowork unified brings Cowork's features into claude.ai chat. When a user starts using it, the Claude Enterprise Analytics API moves that person's usage out of the chat and Cowork figures and into the Chat and Cowork unified figures. Usage from the days before the switch stays under chat or Cowork, so that history keeps its labels.

The move is between product categories only. Organization-wide figures, including total token usage, total cost, and overall active user counts, do not change. Some activity, such as voice mode, can still be reported under chat or Cowork afterward, and the switch day itself can be split between products.